**Q: Some of our developers haven't updated Claude Code in a while. Will any version pick up Enterprise Admin Console settings, and does the VS Code extension matter?**

Older versions won't do. To follow the console settings of a Claude Desktop third-party (3P) organization, developers need Claude Code 2.1.336 or later, along with the same version of the VS Code extension. An earlier version either ignores the console or follows only part of it.

In-app sign-in raises the minimum. In-app Google, Workforce Identity, and Entra ID sign-in all need a version later than 2.1.336. If your organization relies on one of those, prepare in-app sign-in as the administrator before developers update.